Model IDs are the strings that go in the `model` field of a Claude API request. Each one maps to a model as follows:

| ID | Model | Status in its family |
| --- | --- | --- |
| `claude-opus-5-6` | Claude Opus 5.6 | Current |
| `claude-fable-5-2` | Claude Fable 5.2 | Current |
| `claude-sonnet-5-6` | Claude Sonnet 5.6 | Current |
| `claude-haiku-5-5` | Claude Haiku 5.5 | Current |
| `claude-opus-5-5` | Claude Opus 5.5 | Previous |
| `claude-sonnet-5-5` | Claude Sonnet 5.5 | Previous |
| `claude-haiku-4-5-20251001` | Claude Haiku 4.5 | Previous |

Only the Claude Haiku 4.5 ID in this list ends in a date suffix.